**Claude Desktop sessions that get an organization's restrictions but not its model or plugins**

A session started by standard Claude Desktop may follow an organization's restrictions while lacking that organization's environment variables, OpenTelemetry collector, plugins, and model. From version 19.9903.0, the app handles server-managed settings this way for any organization left out of the computer's list of allowed organization IDs. That list is the managed setting `allowedAdminConsoleOrgUUIDs`, and the behavior applies on computers that set it.